**I sell mostly through Shopify and my books never quite match what it paid me. Will Anthropic's small-business plugin actually look at that?**

Yes. Its month-end-prep skill, which reconciles a business's accounting ledger against payment settlements, treats Shopify settlement reconciliation as a first-class leg of the month-end close. The reason the skill gives is that Shopify orders, payouts and fees each land differently, and that Shopify is a common source of unexplained gaps. A mismatch like yours is therefore something the skill is built to examine directly during the close, alongside settlements from PayPal, Square and Stripe. The Shopify mapping is in the skill's `reference/v2_sources.md` file. Claude surfaces what it finds as flags and never voids or modifies a ledger transaction itself, so you make any corrections in the ledger.